**Can my mod react when its `Client` file fails, or am I stuck with the error line?**

It can react. When the file that a `Client` element runs fails to load, draw, or run, a Claude Code mod's hooks receive a `ui.fault` event. If your mod handles `ui.fault`, Claude Code then draws the render site again. A render site is a place a mod can draw, such as a pane or the band above the prompt, and your `ui.render` hook returns what goes there.

Check your version first, because the `ui.fault` event requires Claude Code v2.1.289 or later. The error you'd be reacting to appears in the terminal as a dimmed line such as `my-mod: Client client/spinner.js: boom` in the `Client`'s place.